**Q: Listing memories in a Bedrock memory store, Go SDK. Do I get a plain slice of `BetaManagedAgentsMemory` back?**

No, the result is a cursor-paginated page with a different element type. In the Anthropic Go SDK (anthropic-sdk-go), the beta method `client.Beta.Bedrock.MemoryStores.Memories.List` returns `(*pagination.PageCursor[anthropic.BetaManagedAgentsMemoryListItemUnion], error)`. The items are of type `BetaManagedAgentsMemoryListItemUnion`, which is not the `BetaManagedAgentsMemory` type that `Memories.Get` returns.

```go
// params is an anthropic.BetaBedrockMemoryStoreMemoryListParams
page, err := client.Beta.Bedrock.MemoryStores.Memories.List(ctx, memoryStoreID, params)
if err != nil {
	return err
}
```

Give it a context, the store's ID as the `memoryStoreID` string, and an `anthropic.BetaBedrockMemoryStoreMemoryListParams` value. The underlying HTTP request is `GET /v1/memory_stores/{memory_store_id}/memories`, which lists the memories belonging to that one store.